# The Train the Trainer kit and its learner workbook

The Claude Academy course AI Fluency for pK-12 Train the Trainer equips a trainer to run a workshop for colleagues. Its complete kit has three pieces: the deck, the facilitator guide, and the learner workbook. The course rests on the AI Fluency Framework, which was developed by Prof. Rick Dakan of Ringling College of Art and Design and Prof. Joseph Feller of University College Cork.

The three pieces divide by audience. Both the deck and the facilitator guide are made for the trainer. The learner workbook is the exception, because the trainer hands it on to the people being trained.

That difference in audience matches a difference in purpose. The workbook turns the workshop into something that participants do, and it has four parts:

- **A warm-up reflection.**
- **The core 4D activities.** The 4D Framework is what the trainer leads colleagues through in the workshop.
- **A delegation matrix.**
- **A commitment**, which closes the workbook.

A useful test for anyone sorting the materials before a session is to ask who will use each item. If the answer is the person leading the room, the item is the deck or the facilitator guide. If the answer is a participant, the item is the learner workbook.